**Q: Region scope on a Foundry Claude deployment: Global vs. Data Zone. Difference? Can any deployment use either?**

**Data Zone** creates a US Data Zone Standard deployment, and that deployment type keeps inference within the United States. **Global** is the other choice for the **Region scope** setting when you configure a Claude deployment in Microsoft Foundry.

Not every deployment can use both. Data Zone is an option only when the deployment is hosted on Azure, where an Anthropic-operated service runs on Azure infrastructure. Deployments hosted on Anthropic support only the Global Standard type, so select Global for those. The hosting option comes from the **Model version** setting in the same configuration step, so pick a version labeled as hosted on Azure if you want Data Zone.